**How do I log the exit code when the process dies, and spot unparseable output?**

I run agents from the Python Agent SDK in a batch job and want the logs to show these two failures separately.

**Answer:** They are separate exception types. `ProcessError` is raised when the process fails, and its `exit_code` attribute holds the exit code. `CLIJSONDecodeError` means that the SDK failed to parse the response. Catch both around the `query()` loop:

```python
import asyncio
from claude_agent_sdk import query, ProcessError, CLIJSONDecodeError

async def main():
    try:
        async for message in query(prompt="Hello"):
            print(message)
    except ProcessError as e:
        print(f"Process failed with exit code: {e.exit_code}")
    except CLIJSONDecodeError as e:
        print(f"Failed to parse response: {e}")

asyncio.run(main())
```

If you later add a `ResultError` handler (SDK 0.2.140 or later), place it above `ProcessError`, since `ResultError` subclasses it.